The platform team behind a recipe-planning app keeps its workspace settings in version control and pushes them with a script. After someone adds storage and review settings to the template, the push needs a second look at its authentication.

The field involved is `inference_data_privacy`, which sets a workspace's External Storage or its human review. In a Claude Console organization, including it in either Admin API request below turns that request into a sensitive action, since it changes where data is stored or how it is protected:

```
POST /v1/organizations/workspaces                  # with inference_data_privacy
POST /v1/organizations/workspaces/{workspace_id}   # with inference_data_privacy
```

The script should send these with an access token that has the `org:admin` scope. A Console Admin API key can't set these values even when an admin allows API keys to perform sensitive actions, because that key belongs to no user or service account.